**Q: I copied a sample from the interface gallery for Claude Code mods and saved it as my whole `register.js`. Shouldn't that work?**

No, because those samples are snippets, not whole mods. Each one is the code for a single element plus anything nested inside it. You need a small host mod whose command, such as `/gallery`, opens a pane. In its `register.js`, paste the sample so it follows the `return` keyword in the `ui.render` handler, replacing the element there:

```javascript
on('ui.render', { component: 'Pane' }, async ($, e, next) => {
  if (e.requestId !== 'gallery') return next(e)
  const { Box, Text, Button, Input, Select, Link, Markdown, Code, Raster, Svg } = $.ui.resolve(e)
  return Text({ italic: true, children: ['italic'] })
})
```

Save the file, then run `/gallery` again to see the new sample.